**My understanding is that the Claude API reports Claude Academy progress per person and per course, rather than as one record per member. Do I have that right?**

Yes. List Academy Enrollments, in the Claude API's Organization endpoints, lists the Academy Enrollments of your organization's members. An Academy Enrollment shows the progress of one member in one Claude Academy course, so every item in the list pairs a single person with a single course. The request is a GET, and its path takes no ID:

```
GET /v1/organizations/academy/enrollments
```